On the last working day of the quarter, a finance controller at a clothing brand has to match the money Razorpay has settled against the company's transactions. She asks a colleague which lookups Claude offers for that job.

Her colleague points to the Razorpay plugin for Claude, which has five settlement tools:

```
fetch_settlement_with_id
fetch_all_settlements
fetch_instant_settlement_with_id
fetch_all_instant_settlements
fetch_settlement_recon_details
```

The names form two pairs and one extra. The first pair refers to settlements and the second to instant settlements, each with a `_with_id` tool and a `fetch_all_` tool. The fifth is `fetch_settlement_recon_details`. The plugin's Claude marketplace listing says that merchants can query settlements through natural conversation and generate settlement reconciliation reports, so the controller can ask Claude for either in plain language.